# How to add input examples to a Claude API tool definition

`input_examples` is an optional field on a user-defined tool in the Claude API. It holds an array of example input objects that show the model, for instance `claude-opus-5-6`, how to use the tool.

**1. Decide whether the tool needs it.** A clear description takes priority. Examples are worth considering when a tool has complex inputs, nested objects or format-sensitive parameters.

**2. Write examples that satisfy the schema.** The JSON below uses a deliberately simple tool to show the mechanics. `get_weather` requires a `location` string and accepts an optional `unit` limited to two values.

```json
{
  "name": "get_weather",
  "description": "Get the current weather in a given location",
  "input_schema": {
    "type": "object",
    "properties": {
      "location": {
        "type": "string",
        "description": "The city and state, e.g. San Francisco, CA"
      },
      "unit": {
        "type": "string",
        "enum": ["celsius", "fahrenheit"],
        "description": "The unit of temperature, either 'celsius' or 'fahrenheit'"
      }
    },
    "required": ["location"]
  },
  "input_examples": [
    {"location": "San Francisco, CA", "unit": "fahrenheit"},
    {"location": "Austin, TX"}
  ]
}
```

Each example must be valid against `input_schema`. Both above qualify. One with `"unit": "kelvin"`, or with no `location`, would not.

**3. Add other optional properties if needed.** Any single tool definition can also carry `cache_control`, `strict`, `defer_loading` and `allowed_callers`.

**4. Send the definition in `tools`.** When that parameter is present, the API builds a special system prompt directing the model to use the tools. Your own system prompt is placed inside it: formatting instructions and the JSON Schema tool definitions come before your text, and the tool configuration follows it.